Working without an SDK, or tracking down a bug in outgoing traffic to Claude, calls for looking at exactly what is sent and received. For an answer that involves a tool, check that the follow-up repeats the tool definition, that the `thinking` block went back, that `tool_use_id` equals the call's `id`, and which `stop_reason` came back. All of these are visible in the JSON request and response bodies of the Claude Messages API tool loop.